Leaving elevated access behind after Anthropic Admin API work in the `ant` CLI starts with `unset ANTHROPIC_AUTH_TOKEN`, which drops the exported `org:admin` token. Next, switch back to whichever profile carried the `*` in `ant profile list` before the admin login, using `ant profile activate`; pick another profile when `admin` or nothing was starred. A setup with no other profile to switch to uses the command below, and it deletes all profiles and all credentials.

```bash
env -u ANTHROPIC_BASE_URL ant auth logout --all
```